An astronomy society wants twenty years of observing logs merged into one consistent database by an unattended agent. Its developer drafted pages of step-by-step procedure for the prompt, yet the trial run still stopped halfway with a list of what it planned to do next.

The effort went to the wrong place. Claude Fable 5.1 can run very long tasks without much guidance on methodology, especially when the goal is clear, so a precise description of the finished database matters more than a long procedure. On complex asynchronous workloads like this one, the useful guidance concerns when to stop. The recommended system prompt block for autonomous work includes these lines:

```text
Do not stop because the context or session is long. End your turn only when the task is complete or you are blocked on input only the user can provide.
```

Without such a nudge, Claude Fable 5.1 sometimes describes its next step and ends the turn.